The sox-testing skill in Anthropic's Finance & Accounting plugin follows a numbered workflow for SOX 404 control testing. Step 1 identifies the controls to test for the chosen control area. Step 2 determines the sample size. Step 3 generates the sample selection from the population. Step 4 creates a testing workpaper, with one template produced for each control. Later steps follow these four.